**Replacing string matching in error handlers**

Dmitri's invoice-processing service decides whether to retry a failed Claude request by searching the error text for phrases. Each time a wording differs from what he expected, a failure lands in the wrong branch.

Version 1.5.0 of the Anthropic TypeScript SDK, released on 2026-11-04, gave him structured alternatives. The client gained error classes for HTTP statuses and for API error codes, so a handler can branch on the class of the error. The release also put three new properties on `APIError`: `apiMessage`, `errorCode` and `details`. On the API side, it added error details types and new error type values.

Dmitri upgrades to 1.5.0, switches his retry logic to check `errorCode` or the error class, and logs `apiMessage` and `details`. Because new error type values arrived in this release, he also reviews his exhaustive `switch` statements.